**Worked Example: Tracing ralph-loop's Stop Hook**

The ralph-loop plugin for Claude Code keeps loop state in `.claude/ralph-loop.local.md`. Its frontmatter holds `iteration`, `max_iterations`, `completion_promise` and `started_at`, and its markdown body is the prompt fed back to Claude each time around. Suppose the file has `iteration: 1`, `max_iterations: 10` and `completion_promise: "All tests passing and build successful"`, and the session tries to exit, which runs `hooks/stop-hook.sh`.

First comes the limit check. It fires only when `max_iterations` is above 0 and `iteration` has reached or passed it, and 1 is below 10.

Next the script looks for completion. It gets `.transcript_path` from the hook input with jq, takes the transcript's last `"role":"assistant"` line, joins its text content, and uses perl to pull out the text between `<promise>` and `</promise>`. Assume that nothing matches the promise this time.

The counter then moves to 2 atomically, through a temp file that replaces the state file:

```bash
TEMP_FILE="${RALPH_STATE_FILE}.tmp.$$"
sed "s/^iteration: .*/iteration: $NEXT_ITERATION/" "$RALPH_STATE_FILE" > "$TEMP_FILE"
mv "$TEMP_FILE" "$RALPH_STATE_FILE"
```

Finally the script blocks the exit and returns the body text as the prompt, here with the system message "🔄 Ralph iteration 2":

```bash
jq -n \
  --arg prompt "$PROMPT_TEXT" \
  --arg msg "🔄 Ralph iteration $NEXT_ITERATION" \
  '{
    "decision": "block",
    "reason": $prompt,
    "systemMessage": $msg
  }'
```

Two endings are possible later. If the last assistant output contains `<promise>All tests passing and build successful</promise>`, the extracted text equals the promise exactly, so the script prints "✅ Ralph loop: Detected completion". If `iteration` reaches 10 first, it prints "🛑 Ralph loop: Max iterations (10) reached." In both cases it deletes the state file and exits 0.